One word stalls a developer at a cinema chain. He maintains the staff scheduling setup, which runs on a supplier's Claude-based product, and the supplier sent him a link to apply to Anthropic. The form now asks how he's applying, and no choice seems to mention a supplier or vendor.

Anthropic's Verification Portal, the site that hosts this form, calls a software vendor a platform or partner. In the application for Enterprise Frontier Safeguards (EFS), which is in beta, a company that came in through its vendor's link therefore selects **From a platform's link** if the form asks how it's applying. The cinema chain's scheduling supplier is the platform in that label. This route is meant for companies whose vendor asked them to apply. A company that no vendor asked uses the main EFS application instead.